Daniel writes a weekly newsletter about listed companies. Each issue draws on consensus figures, the state of the economy, company basics, headlines and past prices, and he hopes to gather that material while drafting with Claude.

The LSEG Connector, from London Stock Exchange Group, lists five tools in the Claude marketplace whose names match those needs. Three share the `qa_` prefix:

- `qa_ibes_consensus`
- `qa_macroeconomic`
- `qa_company_fundamentals`

The other two are `insight_headlines` and `tscc_historical_pricing_summaries`. Going by the names, the `qa_` group relates to consensus, macroeconomics and company fundamentals, while the last pair relates to headlines and historical pricing summaries. All five are among the 20 tools on the listing, which says that users can access deep market insights through natural language interactions. Daniel finds the connector under "LSEG" on claude.com, where the "Add to Claude" option appears.